**I'm used to choosing a `budget_tokens` number for thinking. How is thinking controlled on Claude Opus 4.8?**

Setting `budget_tokens` by hand is extended thinking, the manual mode found on earlier models. Claude Opus 4.8 uses adaptive thinking, where the model itself decides how much to think.

You still have influence over that decision, through the effort parameter, which steers adaptive thinking. On the Claude API, effort defaults to `high` for Claude Opus 4.8, so a request that leaves it unset runs at that level.

Defaults vary across models. Claude Opus 5.6, for example, defaults to `medium`, which is worth remembering if the same code sends requests to both.